**`"defer"` in Claude Agent SDK `PreToolUse` hooks**

`"defer"` is one of the four values of `permissionDecision`, the field a Claude Agent SDK `PreToolUse` hook sets inside `hookSpecificOutput` when a tool call is requested. Returning it ends the turn with a result message whose `stop_reason` is `"tool_deferred"`, so the call can be resumed later. It is available in the Python and TypeScript SDKs.

```python
return {
    "hookSpecificOutput": {
        "hookEventName": input_data["hook_event_name"],
        "permissionDecision": "defer",
    }
}
```